# Troubleshooting Claude Tag: a `401` or `403` although a working credential is attached

**Symptom.** In a Slack channel, Claude's request to a host fails with `401` or `403`, even though another bundle that reaches the channel holds a valid credential for that host.

**Cause.** Claude Tag selects one credential per request and has no fallback after a failure. When the winning credential is rejected with `401` or `403`, Claude does not retry with the next one.

**Find what reaches the channel.** Open the channel's page from the **Channels** tab at `claude.ai/admin-settings/claude-tag`. Its **Claude's access** table lists every connector, plugin, skill, and repository that applies, including inherited ones. A bundle from the **Bundles** tab has its own row with its items underneath, and the **Inheritance** column shows where each bundle, and each item outside a bundle, comes from.

**Work out which credential acted.** Bundles apply at three scopes: channel, workspace, and **Slack** (all connected workspaces and channels).

- When the credentials sit at different scopes, the narrowest wins: channel over workspace, workspace over **Slack**.
- Only credentials that cover the request are ranked. A credential can be limited to certain paths or HTTP methods, and a request outside those limits goes to the next credential that covers it, in the same order.
- When the credentials sit at the same scope, an admin can't configure their order.

**Fix.** If the failing credential is the narrowest one covering the request, that credential needs correcting, since a valid one at a wider scope won't be tried. If two credentials overlap at one scope, remove the overlap. You can't predict which key acts in that arrangement, and a security review can't either.